**Four Misconceptions About the Claude Files API in Java, Corrected**

The Files API stores uploads that messages can then reference by ID. Each belief below is wrong for Anthropic's Java SDK.

**"File calls must send `files-api-2025-04-14`."** That header belongs to the beta period. The feature is now out of beta, `client.files()` works with no beta header from SDK 2.56.0 onward, and older code can be moved off the header.

**"Leaving the old header in place changes nothing."** It affects what comes back about expiry. `FileMetadata.expiresAt()` is an `Optional`, empty when the file has no expiry. Requests carrying `files-api-2025-04-14` receive the value only when it is set, which is a reason to call `client.files()` without the header:

```java
// meta: the FileMetadata returned by client.files().upload(...)
System.out.println(meta.id() + " " + meta.expiresAt()); // an Optional
```

**"An expiry can be any duration, and I can adjust it afterward."** `expiresInSeconds`, set on `FileUploadParams` at upload, takes whole seconds no lower than 3,600 and no higher than 7,776,000, which means 1 hour through 90 days. The clock starts at the upload. Once set, the expiry can't be changed.

**"When the expiry passes, deletion is guaranteed."** What can be counted on after expiry is that a message referencing the file fails. Expiry isn't a guaranteed-deletion control, and the File expiration part of Anthropic's Files documentation should be read before any data-handling decision rests on it.